**Half-open ranges: how Claude API citations mark a location**

When the citations feature is enabled on a `document` block in a Messages API request, Claude's answer carries citation objects that point to the passages supporting each claim. Every such object gives a location as a start and an end. The start is part of the cited span and the end is not, which makes the range half-open.

The unit of measurement follows from the citation's `type`, and each type has its own pair of field names:

| `type` | Document kind | Start field | End field |
| --- | --- | --- | --- |
| `char_location` | Plain text | `start_char_index` | `end_char_index` |
| `page_location` | PDF | `start_page_number` | `end_page_number` |
| `content_block_location` | Custom content | `start_block_index` | `end_block_index` |

Consider characters first. In the plain text document "The grass is green. The sky is blue.", the opening sentence is cited as "The grass is green. " from 0 to 20, and that span includes the space after the period. The next citation, "The sky is blue.", begins at 20 and ends at 36. Position 20 belongs only to the second sentence.

Pages are counted from 1, yet the end stays exclusive. A passage on page 5 of a PDF is reported with `start_page_number` 5 and `end_page_number` 6.

A custom content document is a list of text blocks supplied by the developer, and its citations count those blocks from 0:

```json
{
  "type": "content_block_location",
  "cited_text": "The exact text being cited",
  "document_index": 0,
  "document_title": "Document Title",
  "start_block_index": 0,
  "end_block_index": 1
}
```

This range covers the first block alone. The `cited_text` value does not count toward output tokens.